**Claude Tag said "request blocked". Should I just have it retry in a few minutes?**

Retrying won't help. In Claude Tag's federated agent access, a message that begins "request blocked" comes with HTTP 403 and means the request was refused on purpose. The rest of the one-line reason tells you what has to change. For example, `request blocked: federated connections work only in agent sessions` means the request came from a personal session such as a direct message, and it has to come from a channel where the connection applies.

The temporary failure is HTTP 503. One caution when reading statuses: a response from your gateway or from the cloud API itself reaches Claude as is, with whatever status that side returned.